Tomás owns a house-painting company and uploads a spreadsheet of his crew's hours. Nothing in the columns says whether the daily totals include the midday meal.

The payroll-prep skill in Anthropic's Small Business plugin warns that breaks can be deducted twice or not at all, because an uploaded timesheet does not show whether lunch is already netted out, meaning already subtracted. The stakes add up: half an hour a day across five people for two weeks is 25 hours.

Assuming the hours are gross and subtracting 30 minutes a day is the mistake the skill names. It tells Claude to ask once: "Does this sheet already take out lunch, or should I?" Claude is then to apply the answer consistently and state which way it went in the run sheet, the payroll summary the owner reviews.